**I run a small shop and have never made a website. If I've added the WeInc plugin to Claude and just say I need a site, which part handles that?**

That request belongs to `make-website`, one of the components of the WeInc plugin for Claude. It is meant for any moment when the user asks for a website, and the example phrasings are everyday ones: "make me a website", "build a site for my business", "I need a landing page" and "a page for my event". Your shop fits the second example closely. As for what you get, WeInc's marketplace listing says `make-website` builds a live-ready WeInc site in seconds.